Months ago, a support engineer named Kofi set up a link from Claude Desktop to a remote server. Now it fails, and he can't remember which port or key file he typed in. He searches his notes before realizing that the app still holds the values.

Each SSH connection in Claude Desktop has its own settings, and they open from the environment selector:

1. Open the environment selector.
2. Hover over the connection, which is listed under **SSH** or **Other machines**.
3. Click the gear icon.
4. If **Edit connection…** appears, select it.

There Kofi finds the **SSH host**, **SSH port** and **SSH key (optional)** fields. He can copy those values into an `ssh -v` command to test the connection in a terminal, or correct the host and key if the remote machine has been refusing his login.